Mei is reconciling the bank account of a pottery studio. Several deposits from Square appear on the statement, and she needs each one tied to the right payout, with the cost of processing recorded in the books as well.

The Numbers Game – Square plugin, which lets accounting firms book a client's Square activity into QuickBooks Online or Xero from Claude, handles this under booking payouts and fees. It does two things for every payout: it matches the Square payout to the bank, and it records that payout's processing fees. Mei can ask Claude to book the studio's payouts and fees. The work goes payout by payout, so each one is paired with the bank and has its own fees entered in the studio's books.